After an organization is deleted, the serialized fields of its logged Access Transparency events still exist. They sit in entry bundles, which belong to a record that has no expiry and from which Anthropic removes nothing, even when the organization merely stops using Access Transparency. Deleting from it would be the same alteration it is meant to expose. That record is the transparency log (beta), read through the Compliance API. The 6-year retention period applies to the Activity Feed's copy of the events, not to the log.